**Q: I'm curious what the social-content-engine skill does if Canva keeps throttling it. Does it ever stop and check with the owner?**

Yes, on the second rate-limit error in a session. The skill's worked example in Anthropic's small-business plugin hits the limit only once, but it says a second hit would have stopped the run. Claude would report what has been generated and what remains, then offer three choices:

```
Canva is rate-limiting us. Where things stand:
  Generated:  posts 1-4 (12 designs)
  Remaining:  posts 5-6 (6 designs not yet generated)

  1. Drop to one candidate each for the last two — finishes now
  2. Pause and resume in an hour when quota refills
  3. Stop here and move to captions with what we have
```

A candidate is one of the alternative designs generated for a post, three by default.